To get an agent and its evals ready for production, an enterprise needs seven pieces of infrastructure, according to Anthropic. They are backend access and capacity, a test case schema and data intake, an MCP gateway, an agent runtime, an observability platform, an evaluation harness, and an agent release CI/CD pipeline. Requirements for security, governance and compliance apply as well, but Anthropic says most enterprises settle those on first adopting Claude rather than while building a particular agent. The list is the production-ready stack in "Don't let infrastructure slow down your agent build."